**`invalid_request_error` when I resume without the advisor tool**

*I'd understood that dropping the advisor from `tools` is allowed. My call counter hit its limit, I removed the tool, resumed a paused turn, and got a 400. What gives?*

Dropping it is allowed only when no advisor call is pending, and yours was. In the Claude Messages API, a `pause_turn` response can hold the advisor's `server_tool_use` block without its `advisor_tool_result`. On resume, the API has to run that call. With the advisor tool (beta) missing from `tools`, there's no definition to run the block against, so you get a 400 `invalid_request_error`.

Put the tool back, along with the `advisor-tool-2026-03-01` header, and resend. Have your counter logic check for a pending call and keep the tool defined whenever it finds one.